**Q: My understanding is that Render's MCP server is useful for troubleshooting, since it can see logs and performance data. Is that right?**

That's correct. Render's official MCP server, listed in the Claude marketplace as the Render connector, can stream logs and analyze performance metrics. Two of its tools concern logs, `list_logs` and `list_log_label_values`, and `get_metrics` covers metrics. An AI app or agent connected to it can therefore work with logs and performance data from natural-language requests, limited to the Render workspace you have chosen.